In the Claude Tag API beta (Claude Enterprise organizations only), `remote_sessions_not_enabled` marks an organization that isn't enabled to run Claude's sessions in the cloud. The status is `403`, and the braces in the message stand for the part that varies:

```text
adding {repositories, Plugins, credentials, or domains} through the Claude Tag API is not enabled for this organization
```

Such an organization can't add repositories or plugins, and it can't add or update credentials or domain entries. Ask the Anthropic account team what it can change.